# Questions and Answers: Auto Mode's Server Check Across Claude Code Versions

Auto mode lets Claude Code approve actions automatically once a classifier has reviewed them. With server-side classifier review, a response can arrive without a usable safety verdict. How Claude Code handles that depends on the version.

**Has Claude Code always ended the turn over missing verdicts?**
No. Releases before v2.1.280 issued an immediate denial for each action in a response that lacked a verdict, and the turn was never stopped. In later versions, repeated verdict-less responses can make auto mode stop the turn with a message that starts `Auto mode is unavailable — the server returned no safety verdict for the last 10 responses`.

**What if a subagent reaches that limit?**
The subagent ends early, with its task unfinished. Its output up to that point still goes to Claude, accompanied by a note that auto mode stopped the subagent.

**Did long conversations get compacted for the server's check in older releases?**
Not on a direct connection to the Anthropic API. Before v2.1.302, Claude Code on such a connection left a conversation uncompacted even after it had grown too long for the server's check.

**Why do these version numbers matter when debugging?**
They tell you which symptoms to expect. A stream of instant denials with no stop message fits a release earlier than v2.1.280. On a direct Anthropic API connection, a conversation that stays too long for the check with no compaction from Claude Code fits a release earlier than v2.1.302. When a denial names `(the conversation is too long for the check)`, running `/compact` shortens the conversation.